Agent Skills on the Claude API run without network access. A Skill is a bundle of instructions, metadata and optional scripts or templates that Claude uses when a request calls for it. When one runs through the Claude API, its code cannot call an external API and cannot reach the internet. A Skill intended for this surface has to do its work without fetching anything from outside.